**Q: Can I stage a domain blocklist in our self-hosted Claude Managed Agents settings now and switch on web access next month?**

Not without side effects. Adding `web_tools.blocked_domains` and applying the change sets the limit for every agent and also turns on web tools. The same holds for `web_tools.allowed_domains` and `web_tools.max_content_tokens`: any one of the three enables `web_search` and `web_fetch`.

From that point, search queries and fetched URLs can carry session text to the search service that your inference provider uses and to the sites that agents read. If you want the tools to remain off until next month, hold these settings back until then. Use the time to check that your provider supports the tools and that any model gateway forwards both tool definitions unchanged.